**Q: Is there a way to have Claude work inside my Word doc or spreadsheet directly? I'm tired of copying text into a chat window and pasting the answer back.**

Yes. Claude for Microsoft 365 is an add-in that appears inside four Office apps: Word, Excel, PowerPoint and Outlook. Once it is installed, Claude works on the files and spaces you have open, so the paragraph, formula or slide in front of you is the thing it acts on. That removes the chat-then-paste loop. A simple first test is to open a real document from this week and ask Claude to refine a paragraph, debug a formula, or build a slide from a passage in a Word document.